**Three things to check after a 401 from a Zoom webhook**

When a Zoom webhook handler answers 401 or reports "Invalid signature", three checks cover the usual culprits. Was the HMAC (keyed hash) calculated over a body that had been re-serialized? Did the code pick the wrong secret, webhook versus OAuth? Was the `v0:{timestamp}:{body}` prefix included character for character? These are the common causes listed under "Signature Verification Fails" in the Common Issues guide of the webhooks skill in the Zoom plugin, a partner-built Claude plugin in Anthropic's knowledge-work-plugins repository.